A site reliability engineer has a Go health check that reports when telemetry from his Anthropic organization last arrived and when delivery last failed. After an SDK upgrade, the fields he used to read are no longer where his code looks for them.

The cause is version 2.24.0 of the Anthropic Go SDK, released on 2026-12-16. It added support for telemetry destinations outside beta and removed deprecated fields from the beta resource. The beta telemetry destinations resource stopped sending a beta value by default and took the same fields as the generally available API.

He now reads `last_error`, `last_error_at` and `last_success_at` under `delivery_health.traces` instead of directly under `delivery_health`. His cleanup script needs an edit too, because the API's response to a delete has `telemetry_destination_id` instead of `id`.